A marketing director keeps a notebook of automation ideas that go nowhere, because each one has to wait in the developers' queue. She assumes that building something herself would take weeks.

The experience of Elli Rader, Chief Revenue Officer at Blank Metal, suggests a much smaller number for at least one tool. Rader built a lead processor plugin in Claude Cowork, which scores incoming leads and enters them in HubSpot. She told Anthropic that the first pass took about 20 minutes to build. At the time of the interview the firm was on its third version, for roughly an hour of total development time, and she noted that the team had also invested in using the plugin and considering improvements.

Rader named that build as her turning point: "I realized how much Claude could actually do without me needing to loop in engineering every time I had an idea."